On Monday morning, an IT administrator named Joel finds that a rule governing outbound traffic is gone. His team's handwritten change log has no entry for it, and he wants a record of what was removed and from where.

The Claude Compliance API keeps one. Deleting an agent proxy rule, the object that decides what happens to a session's matching outbound requests, produces a `ccr_agent_proxy_rule_deleted` activity:

```
GET /v1/compliance/activities?activity_types[]=ccr_agent_proxy_rule_deleted
```

The entry carries `rule_id` for the deleted rule (like "apr_01HX...") and `profile_id` for the agent proxy profile it belonged to (like "capp_01HX..."). Two more fields, the boolean `deleted_with_profile` and the optional `cascade_trigger_credential_id`, describe whether the removal was part of a larger deletion. Joel should keep paging until `has_more` is `false`, since a page can be short while more results remain.